**A pause requested alongside other work**

Customers of a moving company see quotes stall. While a truck-packing calculation runs, one response asks both for a pause and for a quick distance lookup, and the Python code sleeps before doing the lookup. With async tools on the Messages API, the application holds a `wait` call only when the response calls nothing else. For a mixed response, it collects finished calls with a timeout of 0 and answers everything at once.

```python
limit = 0
if all(call.name == "wait" for call in calls):
    timeouts = [call.input.get("timeout_seconds") for call in calls]
    limit = min([MAX_WAIT_SECONDS, *(t for t in timeouts if isinstance(t, int))])
late_results = take_finished(limit)
```

Here `calls` is the response's `tool_use` blocks, `MAX_WAIT_SECONDS` is your maximum wait, and `take_finished` waits for and gathers final results. A hold ends when the first running call finishes, or when the smallest of your maximum and the integer `timeout_seconds` inputs runs out.